Cresta Conductor is described as a self-improving meta-agent, meaning an agent that helps build other agents. It helps builders turn what they learned from an agent build into a reusable memory artifact that captures patterns, business rules, and evaluation approaches. Builders can share that artifact with the rest of their team as a skill. After an agent launches, production interactions, workflow outcomes, and feedback become new signals for the next improvement.